Twenty is the most bot accounts that one github.com repository can name for Claude to work on their pull requests. The accounts that count as bots belong to other services and have logins ending in `[bot]`. One entry invalidates all the others: adding `claude[bot]` gets the entire list rejected, so that account must be omitted. These rules govern `bot_authors`, the key under `steward:` in `.claude/skills/steward/SKILL.md` that tells PR Steward, Claude's feature for fixing pull requests, which bots are listed.